Seeing which Claude Managed Agents vaults exist and looking inside one are separate permissions on Claude Platform on AWS. A role with `ListVaults` can call `GET /v1/vaults` and no other vault route, just as `CreateVault` allows only `POST /v1/vaults`. Opening a vault with `GET /v1/vaults/{id}`, listing its credentials with `GET /v1/vaults/{id}/credentials`, or fetching one with `GET /v1/vaults/{id}/credentials/{id}` takes another AWS IAM action, `GetVault`. Whichever vault or credential route is called, the CloudTrail record is a Management event.